# Decision guide: can sessions be given this identity or credential?

Use these questions when running Claude Code's self-hosted Agent Proxy (public beta), the proxy that carries outbound traffic for self-hosted runners and the sessions on them. The orchestrator mentioned below starts on-demand runners.

**Is it an identity that sessions can use?** The runners' identity counts, as do the proxy's cloud identity and credentials stored in Claude Tag bundles or the secrets file. If so, limit its rights. It must not open a route to the secrets, machines, disks, snapshots, or VM images of the proxy, the orchestrator, or other runners.

**Does it have rights in a Kubernetes cluster hosting the proxy, a runner, or the orchestrator?** Remove any cluster-wide role. Remove the ability to read Secrets, to exec into pods, and to create, change, or delete resources. The restriction covers every namespace of that cluster, including ones where none of these components run.

**Can it read from a secret manager?** Look at which secrets. Those used by the proxy, runners, or orchestrator must be out of reach, with two exceptions: the proxy can read its own secrets, and a runner can read the secret it starts with.

**Is it the proxy's own cloud identity?** Do two things before letting sessions use it. Keep secret stores and other risky hosts out of its secrets file entry. Then turn on blocks for dangerous cloud calls with the `SELF_HOSTED_AGENT_PROXY_BLOCK_DANGEROUS_CLOUD_CALLS` environment variable. Those blocks are best-effort, and the limits on the identity's rights still apply.

These rights are examples of what to rule out. Cloud VM rights and the ability to impersonate identities or grant roles fall under the same no-route rule.